A Java team building a documentation-site manager wants Claude to read and modify Markdown pages. Some generated reference pages are enormous, and the team wants a ceiling on how much text comes back when Claude opens one.

The Claude API's text editor tool covers both needs. It is declared by type and name:

```json
{"type": "text_editor_20250728", "name": "str_replace_based_edit_tool"}
```

An optional field, `max_characters`, caps the output of the `view` command, which is the command that returns file contents or a directory listing.

In the Java SDK, the team uses the typed `ToolTextEditor20250728` builder from `com.anthropic.models.messages`. Other statically typed SDKs follow the same naming pattern. The tool takes no `input_schema`, and the team's own code performs each file operation that Claude requests.